The `_` prefix on a response method in the Anthropic Java SDK marks the accessor for a property's raw JSON value. Such a method returns a `JsonField`, a class in the `com.anthropic.core` package. For the `id` property of a Messages response from the Claude API, the accessor is `_id()`:

```java
import com.anthropic.core.JsonField;

JsonField<String> id = client.messages().create(params)._id();
```

The snippet assumes an `AnthropicClient` called `client` and a `MessageCreateParams` called `params`. From the returned field, code can test `isMissing()` and `isNull()` or read the value with a method such as `asString()`.